The developer-productivity group at a fintech wants a gallery of past coding-agent sessions for new hires to study. After the first import, several prolific engineers are missing from it.

How those engineers run Claude Code explains the gaps. The Compliance API excludes Claude Code usage in three cases:

- it is authenticated with a Claude Console Developer API key;
- it runs through a cloud platform, whichever one;
- it runs in a Claude Code cloud session, meaning a session on cloud infrastructure instead of the user's own machine.

The third case has a condition. The remote session endpoints, which serve sessions in the cloud, do return a Claude Code cloud session, but only when it belongs to a project in the new projects experience. The gallery's builder should check each absent engineer's setup against these three cases and label the gallery as partial instead of debugging the importer.